**When is it worth giving every Claude Managed Agents session its own sandbox on self-hosted infrastructure? We're on Kubernetes, if that matters.**

Pick sandbox per session when you want stronger isolation than the in-process pattern provides. In process, the worker runs tool calls in one shared working directory. With sandbox per session, a poller claims each session and launches a brand-new sandbox for it.

Three needs point toward this pattern: a fresh filesystem for every session, resource limits, and network controls set per session. Kubernetes does matter here, because a Helm chart is available for it. Both the `ant` CLI worker and the Python, TypeScript, and Go SDK workers support sandbox per session in the self-hosted Managed Agents beta.